**Q: My teammate and I remember a decision differently. I assume Meeting Memory by Grain would just give me an unsourced summary, so it couldn't settle whether someone really agreed to something. Right?**

That assumption is mistaken, going by the plugin's Claude marketplace listing. Meeting Memory by Grain includes a component named what-did-we-say, which the listing describes as answering from the Grain meeting record "with cited evidence." Your situation is one of its stated uses: it is meant for when the user asks whether someone actually said or agreed to something. The listing gives other uses as well, including questions about what was said or decided and why, and questions about what keeps coming up.